Teachers using a school timetable assistant report unanswered questions. The pattern: a room-allocation solver runs in the background, Claude is busy calling lookup tools, and the app attaches the teacher's question to the next batch of tool results.

This is a known gap with async tools on the Claude API. When a user message interrupts a `wait` call, Anthropic recommends adding text to that call's answer, telling Claude to make any needed call or else reply in a response with no call. While Claude is calling other tools, there is no wait call to answer, so that text has no place to go. On models that support async tools, Claude's reply then often doesn't reach the application.

If the teacher's message can wait, the app should keep it until Claude calls only `wait` or ends its turn, and send it then.